A staff scientist is asked for a single page describing her proposed project and would like text she could reuse as an abstract. Skill 8 (Integration and Synthesis) in the scientific-problem-selection skill of the Bio-Research plugin, in anthropics/knowledge-work-plugins, specifies a 1-page written summary of about 250-300 words that could serve as an abstract or summary. It has four paragraphs with set lengths. The first gives the setting and problem in 2-3 sentences. The second presents the approach and its novelty in 3-4 sentences, making it the longest allowance. The third explains why the project will work, through risk mitigation and her advantage, in 2-3 sentences. The fourth states impact and timeline in 2-3 sentences. She drafts each paragraph to its count and then checks the total against the word range.